Workspace scope governs vaults and credentials in Claude Managed Agents (beta). A vault collects an end user's third-party credentials, and every API key that has access to the workspace is able to reference that vault or its credentials when it creates a session. Developers should keep this reach in mind as a warning. Access is revoked by deleting the vault or deleting the credential.